Before each nightly run, a craft brewery's batch-analysis tool starts a fresh virtual machine, executes its scripts on the fermentation logs and shuts the machine down. The developer who wrote that wrapper spends more time repairing it than improving the analysis.

Claude Managed Agents, Anthropic's hosted agent product, makes the wrapper unnecessary. Each run of an agent is called a session, and for every session Anthropic provisions a separate sandboxed container in which the agent's tools execute. Tuesday's analysis and Wednesday's analysis are two sessions with a container each. The developer supplies an agent config (tools, skills, model, system prompt) and an environment config (the sandbox), then starts a run with `sessions.create()`.

One exception applies. With a `self_hosted` environment, the tools execute on the developer's own worker instead of in a container that Anthropic provisions.